The readiness check for a choir-rehearsal scheduling agent is stuck on `degraded`. Its developer had just rebuilt the self-hosted Claude Managed Agents Compose stack from the window where he also types `ant` CLI commands.

That window explains the problem. It exports `ANTHROPIC_BASE_URL=http://127.0.0.1:8400` and an `ANTHROPIC_API_KEY` holding the server API key, so that `ant` reaches his own server. When `docker compose up` runs there, Compose hands both variables to the server, and the server sends its calls to itself instead of to the Claude API.

The working layout is two terminals, both opened in the `compose` directory. The first takes every `docker compose` command, and the second belongs to `ant`. To recover, he goes to the first terminal, where `ANTHROPIC_BASE_URL` isn't set, and runs:

```bash
docker compose up -d
```

If the status still doesn't become `ready`, `docker compose logs -f cma-server` shows what failed.